**`limited` networking now reaches `web_search` and `web_fetch`**

`limited` networking in a Claude Managed Agents cloud environment extended its host list, `allowed_hosts`, to the web tools on October 7, 2026. The effects were:

- `web_fetch` on a URL whose host is not matched gives the agent a `url_not_allowed` error result.
- `web_search` drops results from unmatched hosts.
- With no hosts in `allowed_hosts`, neither tool returns a page or a search result.

Self-hosted environments and `unrestricted` networking place no such limit on these tools.